**The agent loop and the Tool Runner**

The agent loop is the cycle in which Claude acts, observes and decides. On the Claude Platform, a developer can write this loop by hand or collapse the hand-written version with the Tool Runner in the Claude SDK. Claude Platform 101 teaches both in a fixed order: learners build the loop themselves first, so that they understand what the Tool Runner does for them when they adopt it.